**I'm skeptical of ROI dashboards. Are the Claude Code value numbers a black box, or can I check and change how they're worked out?**

You can do both. On the Value tab of Analytics > Claude Code, part of usage analytics for Claude Team and Enterprise plans, every formula is shown inline, and you can adjust the inputs to match your organization's assumptions. The tab reports estimated productivity lift, annual time recovered, cost per commit, cost per PR, cost per session, top spenders, spend concentration, automation leverage, observed metrics and calibrations. If a figure such as time recovered looks off for your team, read its formula and change the inputs.